Tom keeps a text file called "later" with a list of changes for his studio's booking site: rename a few form labels, remove an unused helper, tidy some error messages. This week he is deep in a client launch and doesn't want to touch any of them.

He can hand the list to Claude Code cloud sessions, which run Claude Code on cloud infrastructure with code from his GitHub repositories. They suit tasks a person wants to queue up: Tom starts the changes in the cloud now and reviews the results later. He can begin them from claude.ai/code, Claude Desktop, Claude Mobile, or the terminal with `claude --cloud`, then go back to the launch while Claude keeps working. This lets him batch similar work, such as all the wording fixes, and delegate during hours when his attention is elsewhere.